**New to all this. Do I have to sign up and get some kind of key before the Context7 plugin will work in Claude Code?**

You don't. An API key is optional for the Context7 plugin, the Upstash-maintained plugin that fetches library documentation for Claude Code. With no key set, the plugin connects anonymously, and your requests share the anonymous rate limits. A key matters when you want to use your own Context7 plan. In that case you create an API key in the Context7 dashboard at context7.com/dashboard and export it as the `CONTEXT7_API_KEY` environment variable before launching Claude Code.